The HIPAA configuration for Claude Code has exclusions. Under it, a Business Associate Agreement (BAA) executed with Anthropic does not cover Claude Code in the Claude mobile app. It also does not cover Claude Code routed through a third-party cloud provider or through a gateway. For the complete list of Eligible Services, Anthropic directs customers to its HIPAA Implementation Guide, hosted at trust.anthropic.com.